**Worked example: a Claude Pro user's project moves to the new version (beta)**

Marta writes software tutorials and has a Claude Pro plan. She keeps a classic project, the older version of Claude projects, for one client. Its knowledge base holds the client's style guide, earlier drafts, and sample code, which Claude uses as background for each chat in the project. Her project instructions ask Claude to use a formal tone and answer from the perspective of a technical editor.

Anthropic has begun moving existing projects for some Pro, Max, and Ultra users to the new version, and Marta is among them. She worked in the project last week, which is within the last 30 days, so an email reaches her before the move. Afterward she finds her instructions, files, complete chat history, and scheduled tasks all present. A friend whose projects haven't been moved yet still has them on the current version in chat and Cowork, where they stay until the rollout expands.

Marta considers deleting the original project to tidy up, and decides against it. Deleting the original would permanently erase its chats, and they would vanish from the new project as well, so the original stays even though she plans to work only in the new one.

She then asks for revisions to several tutorials, and Claude splits the work into parallel threads in the cloud. The project draws on her Pro plan's usage like any other use of Claude, and running several threads at once uses it faster.